# Decision guide: a Claude Desktop SSH session has lost its launcher

Some organizations have their SSH hosts name a launcher, a program that starts Claude Code for Claude Desktop's SSH remote sessions. When a launcher started a session, or started the session that it was made from, the user can meet one of two cards.

## Which card appears

| Card | When the user sees it |
|---|---|
| "This session needs your organization's launcher" | Only if a new session can use an AWS or Google sign-in on the host |
| `Continue without your organization’s launcher?` | In Claude Desktop 18.57950.1 or later, in place of the first card, when the host's managed settings named the launcher that started the session, now name none, and `claudeCodeProcessWrapperEnabled` is on |

## Which action to take

**Continue the same session when the first card appears.** An administrator checks two things: the host still names the launcher, and `claudeCodeProcessWrapperEnabled` is on. Both are needed.

**Start fresh.** From the first card, the user selects **New session**. The new session relies on the host's AWS or Google sign-in, provided the host has one. This suits a user who doesn't need to continue the earlier session.

**Keep the session and drop the launcher.** From the second card, the user selects **Continue without launcher**. The session moves to the AWS or Google sign-in on the host. Two consequences deserve a look before clicking: the move is permanent, and the session then runs outside any sandbox that the launcher set up.

A user who depends on that sandbox should ask the administrator why the host's managed settings stopped naming a launcher before selecting **Continue without launcher**.